**Confirming the gateway's concurrency limit from its logs**

*How can I tell which upstream request limit a replica is really running with, and whether it's being exceeded?*

Two strings in the Claude apps gateway's logs answer that. Search the startup output for the line containing `upstream requests:`, which reports the limit on simultaneous upstream requests currently in effect for that replica.

For overload, search for `client requests are open`. A replica logs a warning with that text while its open requests outnumber the limit. The warning is throttled to once a minute at most, so the count of these lines won't tell you how many requests were affected. It tells you that the replica was over its limit around that time.